The Open metric in the Claude for M365 add-in for Outlook counts presses of Open on an email draft that Claude wrote. If Outlook doesn't open the draft, the metric can say which item the add-in counts as over Outlook's limits: the subject, the number of recipients, one recipient's name or address, or the draft's HTML. The label comes from a fixed set of values and is sent to Anthropic with the add-in's other metrics. Usage events and traces don't include it.